**Who sent this error result? My code never answered the call.**

*So this is odd. In my Claude Managed Agents session with async tools (beta), a call shows an error result on the stream, and my logs say my app never replied to it. Where did it come from, and do I need to do anything?*

Error results don't always come from you. Three situations produce one:

- The server closed the call, for example at an interrupt.
- The call was denied.
- The call was to a built-in or MCP tool, and it failed.

What you need to handle is the work on your side. If your application is still carrying out that call and the work must not continue, stop it in your own code.